**Where a resumption token can and can't be used**

Two Amazon Bedrock setups can't continue a paused Claude response with a resumption token: anything in AWS GovCloud, and Converse calls on bedrock-runtime, where only InvokeModel supports it. Outside those cases Amazon Bedrock has the capability in beta. So do Microsoft Foundry, the Google managed and Anthropic managed versions of Claude Models on Google Cloud, Claude Platform on AWS, and the Claude API itself. The capability's name is Resumable Messages.